A fundraiser at a small charity faces a long list of possible funders and has time to approach only a handful. Kindora was made for this task. Anthropic's guide "The Founder's Playbook: Building an AI-Native Startup" says the AI-powered platform was built by a nonprofit executive, who used Claude Sonnet to create a tool for intelligently matching charities with funders. Kindora filters thousands of matches down to the few worth pursuing. It also offers an MCP connector, which lets nonprofits reach Kindora's prospecting tools directly within Claude, so the fundraiser could use those tools from inside Claude itself.